A pre-earnings analysis needs a specific company, and a user may start one without naming it. In that case Claude is instructed to ask the user which company is reporting; if a ticker came with the request, the instruction is to use that ticker. This handling of a present or missing ticker belongs to the `earnings-preview` slash command, part of the equity-research vertical plugin in Anthropic's `anthropics/financial-services` GitHub repository.